Visitors to a science museum will soon ask an audio-guide app about the exhibits. Its developer manages the setup with the Anthropic Terraform provider on Claude Models on Google Cloud (Anthropic managed). She hopes that one run can create a fresh workspace and act inside it, and that naming the workspace will fence in her credentials.

Neither works. On this platform and on Claude Platform on AWS, the provider block takes `workspace_id` in place of the `organization_id` that the Claude API requires, and that value names the workspace the provider acts in. The workspace has to exist before she runs `terraform plan`, so it must be created first.

Naming a workspace is also not an access boundary. What her cloud credentials can reach is decided by the cloud's IAM, so any restriction belongs in her Google Cloud IAM setup.